**Q: I thought Session history showed all my Claude chats. I switched projects and this morning's conversation isn't there. Neither is one I started in the browser.**

The lists are scoped by folder. In the Claude Code VS Code extension, both Session history and the sessions list show sessions for the folder you have open. To get this morning's conversation back, open the folder where you started it.

Sessions you started on claude.ai are in a different spot: the **Cloud** tab, which was the **Web** tab before v2.1.333. You can continue those cloud sessions on your computer if you signed in with a claude.ai subscription. When the open folder is a GitHub repository, that tab shows only that repository's sessions.